**Sending a session to a test environment when a default is already configured**

Suppose a machine has `remote.defaultEnvironmentId` set in its Claude Code settings, and a smoke test has to run on a separate test environment. The setting can stay as it is, because an environment ID given on the command line wins over it. The flag that carries the ID is `--environment`, available from Claude Code v2.1.224 for self-hosted environments (public beta, Team and Enterprise plans), where cloud sessions run on your own runner image.

```bash
claude -p "<prompt>" --environment <environment-id> --output-format json
```